Claude Opus 5.5 remains callable even though it is no longer the current Opus model. Its lifecycle status is "Active (legacy)": the model is still available, and developers should consider migrating to Claude Opus 5.6. Claude Opus 5.5 was released on September 22, 2026. Its retirement is stated as a lower bound, not sooner than September 22, 2027, so that day is the earliest possible retirement and not a fixed shutdown date.